**Gating a deployment before it goes live**

An open URL for the Chat SDK × Claude Managed Agents research analyst would let any visitor spend the owner's money on research turns and read all transcripts. For that reason the quickstart says to enable the platform's access protection ahead of deploying, and to regard it only as a temporary measure. The lasting fix is real authentication in place of the demo identity check, which accepts every caller: the `getUser` function in `src/bot.ts`.